A project coordinator offers a customer four possible meeting times and blocks them all. Once the customer picks one, she still has to send the invitation, attach a video link and clear three leftover blocks, and she often forgets the last step.

Blank Metal's scheduling automation in Claude Cowork covers that cleanup. Elli Rader, the engineering firm's Chief Revenue Officer, explained to Anthropic that when the client chooses a time, the team tells Claude. Claude then finalizes the right time, invites the client, adds a Zoom line and deletes all the other holds, meaning the placeholder blocks that it had put on everyone's calendars.

Rader also described how the setup changed. She started it as a task in Cowork. When it began giving her errors after a couple of weeks, Claude suggested that she turn it into a project, so she did, and it now exists as a Cowork project.